**What was on Inscribe's roadmap when Anthropic wrote about it?**

At the time of Anthropic's case study, Inscribe planned to expand its suite of AI Risk Agents, the Claude-powered tools it offers banks and fintechs, in order to automate and improve fraud, credit, and compliance workflows. CTO and co-founder Conor Burke described the larger goal: "We're driving towards mass adoption of AI in financial services, helping the industry achieve the full potential of digital transformation." Inscribe also saw its partnership with Anthropic as key to staying at the forefront of AI innovation in the financial sector.